**We call Claude from services in several languages. What's the retry-count setting named in each Anthropic SDK?**

Every SDK retries fast mode `429` errors up to two times by default, and each exposes the count under a name that fits its language:

| SDK language | Setting |
| --- | --- |
| Python | `max_retries` |
| TypeScript | `maxRetries` |
| PHP | `maxRetries` |
| Java | `.maxRetries()` |
| C# | `MaxRetries` |
| Go | `option.WithMaxRetries()` |
| Rust | `.max_retries()` |

Fast mode here means requests sent with `speed: "fast"`. In Python, the count can be applied to one call through `with_options`:

```python
client = anthropic.Anthropic()

client.with_options(max_retries=0).messages.create(
    model="claude-opus-5-5",
    max_tokens=1024,
    speed="fast",
    messages=[{"role": "user", "content": "Hello"}],
)
```

A value of `0` switches the automatic retries off.